**Design note: counting content block types with the Anthropic C# SDK v13**

*Goal.* A C# service wants a metric for each kind of content block that Claude returns, plus special handling for tool use. It runs on version 13.0.0 of the `Anthropic` package, which uses API version `2026-10-21`.

*Background.* `ContentBlock` is a union class: one type that stands for several variant classes, such as `TextBlock`. The property that tells the variants apart was a `JsonElement` in v12. In v13 it is an `ApiEnum<string, T>`, where `T` is a new enum with a member for each variant, here `ContentBlockType`. `RawMessageStreamEvent.Type` changed the same way, as did the few unions that are distinguished by `Name` or `Command`, such as `BetaMemoryTool20250818Command.Command`.

*Decision 1: branch on the enum.*

```csharp
if (block.Type.Value() == ContentBlockType.ToolUse) { }
```

This line takes the place of v12's `if (block.Type.GetString() == "tool_use") { }`.

*Decision 2: label metrics with the string.* `block.Type.Raw()` gives the underlying text, including a type for which this SDK version defines no enum member. A metric labeled that way still names an unfamiliar block type.

*Decision 3: leave variant code alone.* A helper that reads `TextBlock.Type` keeps working with a `JsonElement`, since the `Type` of a variant class did not change.

*Out of scope, but noted.* Part of the service calls Claude through an `IChatClient` adapter created with `AsIChatClient()`. In v13 those adapters ignore `ChatOptions.Temperature`, `ChatOptions.TopK`, and `ChatOptions.TopP`. The service's dashboard should therefore stop presenting those three settings as though they affected requests made through the adapter.